# How to list a Claude Enterprise organization's connectors with cURL

Connectors, and the requests members make for them, live in the Connectors API, a part of the Admin API that is separate from the Compliance API. You can still read them with a Compliance Access Key.

**1. Check eligibility.** The Connectors API is in beta for Claude Enterprise organizations, and organizations with HIPAA readiness enabled cannot use it. The Compliance API must be on, and your key needs `read:compliance_org_data`.

**2. Send the beta header.** Every request needs `anthropic-beta: ce-connectors-2026-09-16`. Leaving it out produces 404 Not Found.

**3. List the connectors.**

```bash
curl --fail-with-body -sS \
  "https://api.anthropic.com/v1/organizations/connectors" \
  -H "x-api-key: $ANTHROPIC_COMPLIANCE_ACCESS_KEY" \
  -H "anthropic-version: 2026-10-21" \
  -H "anthropic-beta: ce-connectors-2026-09-16"
```

The result includes connectors that Anthropic added. For each connector you see whether it is on, which tools it restricts, and who added it. `GET /v1/organizations/connectors/{connector_id}` returns the same kind of information for a single connector.

**4. Check role permissions.** Call `GET /v1/organizations/connectors/{connector_id}/rbac_roles` to learn what each custom role allows on that connector.

**5. Switch organizations when needed.** One call reads one organization. A key that covers the parent organization defaults to the linked organization in which it was created. To read another, add the `organization_id` query parameter with a linked organization's UUID or its `org_`-prefixed ID. The parameter behaves as it does on the Plugins API read endpoints.

```bash
curl --fail-with-body -sS \
  "https://api.anthropic.com/v1/organizations/connectors?organization_id=91012d09-e48b-438e-a489-1bebfd8fa6f9" \
  -H "x-api-key: $ANTHROPIC_COMPLIANCE_ACCESS_KEY" \
  -H "anthropic-version: 2026-10-21" \
  -H "anthropic-beta: ce-connectors-2026-09-16"
```